A skeptical engineering manager has watched an agent say it will remember a preference, then watched its container shut down. She wants evidence that the note survived. The docker-memory demo in Anthropic's claude-quickstarts repository has a built-in test for this.

After the first session ends and its container exits, she runs the same `ant beta:sessions create` command again, this time with `text: 'What do you know about my preferences?'` as the first message. A fresh container downloads the memory store and the agent answers from it, which shows that the memory outlived the original container. To see the server's copy directly, without going through the agent, she lists the store, where `$store` holds its ID from `claude-lock.json`:

```sh
ant beta:memory-stores:memories list --memory-store-id "$store" --view full
```